All-Staff 101 Sessions are workshops of 30–60 minutes that cover the basics of Claude for a Claude Enterprise deployment: navigating the interface, writing effective prompts, and using core features like Projects and Artifacts. They run at launch and are repeated for new hire cohorts. The sessions come first in a structured training program, which moves users past initial curiosity into productive, habitual use and reduces the support burden on IT teams and on champions, the early adopters who help drive adoption.